**Q: `approve_each_round` — what does it actually gate?**

It gates the run. In eval hill-climbing on a Claude-powered app, a round is one change followed by a full pass over the fixed eval. With `approve_each_round` set, you are first shown the proposed diff and a one-line rationale for it, and the round waits until you answer yes.

Answering no does not make the round vanish from the record. It is counted as a reverted round, and the reason you gave is written to `change.md`. If you decline an edit because it rewrites a part of the prompt you want kept as is, for example, that explanation stays on file for the round.